The roadmap for a network-protocol fuzzing dashboard has a rewrite penciled in for spring 2027. Its tech lead would like to leave the model integration, which calls Claude Mythos 5.1, untouched until then, and worries that the model could disappear midway through the project.

Anthropic's lifecycle commitment covers that window. Claude Mythos 5.1 (`claude-mythos-5-1` on the Claude API) was released on September 1, 2026, and its retirement is set at not sooner than September 1, 2027, one year after release. The wording matters: September 1, 2027 is the earliest possible retirement date and is not an announced shutdown date.

The model's status is "Active (verification required)", meaning that it is in service and limited to organizations verified through Anthropic's verification programs. Since Claude Mythos 5.2 is now the current Mythos model, the lead can add an evaluation of it to the rewrite.